**Q: What does `[not started: no mock]` mean in my eval output?**

It means one of your plugin's MCP servers has no mock files. By default, Claude Code's `claude plugin eval` registers a substitute server for each server name your plugin declares. A substitute with nothing to answer from is listed in the case's `mocked:` progress line in this form:

```
plugin_<plugin>_<server>[not started: no mock]
```

Claude can't call that server's tools in the run, because an unmocked tool is unavailable. If the case needs them, add a Markdown file per tool at `evals/mocks/<server>/<tool>.md`. Alternatively, pass `--allow-real-servers` to start the real process, which runs as you outside the run's sandbox and needs an `--allow-tools` grant for its tools.